The product photos on a furniture maker's in-chat cards won't load, although each image address points to a picture on the company's own website. The person maintaining the server wants to know what is stopping them.

According to the widget-templates reference of the `build-mcp-app` skill, in the mcp-server-dev plugin of anthropics/claude-plugins-official, an MCP app widget runs in an iframe whose CSP (content security policy) blocks remote `img-src`. The fix moves the download to the server. The tool handler fetches the thumbnails server-side, embeds them as `data:` URLs in the JSON payload it returns, and the widget renders its images from those URLs. The reference also says to add `referrerpolicy="no-referrer"` as a fallback. Its carousel template sizes each picture with these rules:

```css
.thumb-box { aspect-ratio: 1 / 1; display: grid; place-items: center; background: #f7f8f8; }
.thumb { max-width: 100%; max-height: 100%; object-fit: contain; }
```